**Two ways a platform avoids accepting new terms**

Earlier signed terms that cover Claude Opus 5.6 are one exemption. The other is confirmation from the account team that the organization has only non-promptable offerings, which removes the requirement for those offerings. Without either exemption, an organization whose platform provides Claude to its own customers, and that wants Claude Opus 5.6 under legacy zero data retention (Legacy ZDR), has to accept the Platform Zero Data Retention terms. In every case the account team still needs to confirm the platform's eligibility.